**Design review checklist for a Zoom Meeting SDK Electron integration**

The Zoom plugin, a partner-built Claude plugin in Anthropic's knowledge-work-plugins repository on GitHub, ships an architecture guide for the Meeting SDK's Electron wrapper. A reviewer can use its list of layers and its implementation guidance as two passes over an app's design.

**First pass: place each piece of code against a layer**

| Core layer in the guide | Question for the review |
|---|---|
| `zoom_sdk` bootstrap/auth wrappers | Which code handles bootstrap and authentication? |
| Meeting service facade | Which code goes through the meeting service? |
| Feature controllers | Which controllers does the app obtain? |
| Settings service/controllers | Where are settings handled? |
| Optional modules | Does the app use any of them? |

The last row needs a specific answer. The guide counts raw data, webinar, AI companion, whiteboard and QA/polling as optional modules, so a whiteboard or polling feature belongs in that row.

**Second pass: check the three recommendations**

1. *Callback routing.* The wrapper reports results through event callbacks. The guide advises centralizing their routing in one internal event bus, so the review confirms that a single bus exists and that callbacks pass through it.
2. *Typed wrappers.* To reduce invocation mistakes, the guide recommends typed wrapper methods per module. The review checks that each module in use, optional ones included, has them.
3. *Return codes.* For diagnostics, the guide recommends logging SDK return codes consistently. The review looks for calls whose codes are logged differently or never logged.